Tomás runs a one-person recruiting practice. He has no developer to call, he has never handled access keys for software, and he pays nothing for his contact data account. He wonders whether he can connect that account to Claude at all.

If the account is with Lusha, a business contacts database, he can. The Lusha plugin for Claude needs one sign-in and no API key, so there is no secret string to generate or paste. Lusha's Claude marketplace listing puts it this way: "One sign in, no API key, every Lusha plan including Free."

Tomás chooses "Add to Claude" on the listing and signs in once. His Free plan qualifies. One condition still applies: revealing a contact uses Lusha credits, and he sees the cost before he spends one.